**Why does this form want two hostnames for one identity provider?**

*Curious more than stuck. We have a single SSO server behind an MCP tunnel in Claude Enterprise, yet the examples for Tunnel OAuth configuration mix two hosts.*

Two different callers reach that server. The member's browser opens **Authorization endpoint**, the `https://` sign-in URL. It has to be public or on your corporate network, for example `https://sso.example.corp/authorize`, and it can't be under `tunnel.anthropic.com`, since tunnel hostnames accept connections only from Claude. Claude itself calls **Token endpoint**, which normally uses the tunnel hostname of the route you added for the authorization server, such as `https://auth.abc123.tunnel.anthropic.com/oauth/token`. For both fields, take the path exactly as the authorization server's metadata gives it. With the browser URL, use the host and port that members' browsers use.